**Q: What format is the audio buffer in when the Zoom Video SDK for Linux hands me raw sound, and how do I find the sample rate?**

`AudioRawData::GetBuffer()` returns 16-bit PCM audio. `AudioRawData` is the object passed to raw audio callbacks such as `onMixedAudioRawDataReceived`, and it describes its own contents. As the Zoom plugin's Video SDK Linux guide shows, `GetBufferLen()` gives the buffer length, `GetSampleRate()` the sample rate, `GetChannelNum()` the number of channels and `GetTimeStamp()` the timestamp.

```cpp
virtual void onMixedAudioRawDataReceived(AudioRawData* data_) override {
    char* buffer = data_->GetBuffer();       // PCM 16-bit
    unsigned int len = data_->GetBufferLen();
    unsigned int sampleRate = data_->GetSampleRate();
    unsigned int channels = data_->GetChannelNum();
    unsigned long long timestamp = data_->GetTimeStamp();
}
```